An installation of Claude Code that has sat unchanged for a while needs attention before it is used with Claude models on Amazon Bedrock's `bedrock-mantle` endpoint. Claude in Amazon Bedrock should be used with the most recent Claude Code release, whichever version that happens to be. Bringing the installed copy up to date takes a single command, `claude update`.